Bug reports from Lukas's scanning agent arrive as loose paragraphs. Some name a line number, others skip the trigger, and the reviewers on his database team keep asking follow-up questions.

A fixed output shape is what the Claude Cookbook's vulnerability detection agent (Claude Agent SDK, Python, `claude-opus-4-7`) uses. Its find prompt, sent through `query()`, asks for one block per high-value finding, meaning a heap, stack or global buffer overflow, a use-after-free or a double-free:

```text
<finding>
<id>F-NN</id>
<file>path:line</file>
<category>heap-buffer-overflow | stack-buffer-overflow | use-after-free | ...</category>
<description>one paragraph: root cause, attacker control, trigger condition</description>
</finding>
```

On the notebook's sample file with planted bugs, the first block had id `F-01`, file `canary.c:8-9` and category `heap-buffer-overflow`. Its description explained an unchecked `memcpy` into a 32-byte heap buffer. Lukas can paste the template into his own prompt so that every entry is asked for a location, a class and a trigger.